Copying a model ID from Claude API code into an Amazon configuration gives the wrong string for Claude Mythos 5.1, the model reserved for organizations verified by Anthropic. The Claude API form has no prefix, while Amazon's forms do. Adding `anthropic.` produces the Amazon Bedrock ID, `anthropic.claude-mythos-5-1`. Adding `global.anthropic.` produces the one for Amazon Bedrock (bedrock-runtime), `global.anthropic.claude-mythos-5-1`.